An agent developer named Tomas follows a simple rule: append each assistant turn to history in full, then answer every tool call in it. He wonders whether the rule still holds when a response moved from one model to another midway.

It needs an exception. In the beta Messages API, a `fallback` block marks the boundary between content produced before and after a fallback hop. When an assistant turn containing such blocks is sent back, some blocks from before the turn's final `fallback` block must be left out. If one of the omitted blocks is a `tool_use` block, Tomas sends no `tool_result` for it. The `fallback` block itself stays in its original position.

Anthropic's refusals and fallback guide explains which blocks to keep. Tomas updates his loop to filter the turn first, so that it never produces a result for a tool call he dropped.